**Finding a presentation before a laptop swap**

A desktop support technician is replacing a communications officer's laptop. She made several briefing decks and mockups with Claude, and he needs to know where they are kept before he wipes the old machine.

In Claude for Government, designs and decks made with Design and Slides open on the user's device, outside the sandbox virtual machine. Claude Desktop stores them in the application data directory:

- Windows: `%LOCALAPPDATA%\Claude-3p`
- macOS: `~/Library/Application Support/Claude-3p`
- Linux: `~/.config/Claude-3p`

That directory cannot be moved, and on Windows it sits outside the roaming profile. To carry her data over, he copies the folders that hold it with his endpoint management tools. On the new device, the copy replaces any Claude Desktop data already there.